After a reorganization, an insurance company relabels hundreds of Claude projects in one batch. The script hits some `429` responses and an occasional `503`. It sleeps a fixed two seconds on the first and stops on the second, because the developer fears applying a change twice.

The batch writes project tags through the Claude Admin API, a beta feature (header `ce-project-tags-2026-10-09`), and both errors should be retried. On a `429`, wait for the number of seconds in the `retry-after` header, then send the request again. That value replaces the fixed sleep.

On a `503`, send the request again. After a `503` on a `POST` request the change might already be in place, and a repeat leaves the same result. The script can therefore resend the failed `POST` and carry on with the batch.